**How do I put an MCP TypeScript SDK v2 server behind Express over HTTP?**

Use the Streamable HTTP transport. Pass your server factory, the `createServer` function that returns an `McpServer`, to `createMcpHandler`, which gives back a web-standard handler. `toNodeHandler` then adapts that handler to Express. Build the app with `createMcpExpressApp()`, route every method on `/mcp` to the adapted handler, and pass `req.body` as the third argument. This example listens on port 3000 at `127.0.0.1`:

```typescript
import { createMcpExpressApp } from "@modelcontextprotocol/express";
import { toNodeHandler } from "@modelcontextprotocol/node";
import { createMcpHandler } from "@modelcontextprotocol/server";

const handler = createMcpHandler(createServer);
const app = createMcpExpressApp();
const nodeHandler = toNodeHandler(handler);
app.all("/mcp", (req, res) => void nodeHandler(req, res, req.body));
app.listen(3000, "127.0.0.1");
```